**Version history comment for slash commands**

The documentation-patterns reference belongs to the command-development skill of the plugin-dev plugin in the GitHub repository anthropics/claude-plugins-official. It shows a Claude Code slash command, which is a Markdown file, carrying its own version history in an HTML comment. The comment holds the fields VERSION, LAST UPDATED and AUTHOR, followed by a dated CHANGELOG, MIGRATION NOTES, DEPRECATION WARNINGS and KNOWN ISSUES. The sample begins as follows, shortened here and with illustrative values:

```markdown
<!--
VERSION: 2.1.0
LAST UPDATED: 2025-01-15
AUTHOR: DevOps Team

CHANGELOG:
  v2.1.0 (2025-01-15):
    - Added support for YAML configuration
-->
```